**I assume the plugin-dev settings example command needs Read and Bash access to do its job. Right?**

It doesn't list either one. The example command create-settings-command.md, part of the plugin-settings skill in Anthropic's plugin-dev toolkit, names only two tools in the `allowed-tools` field of its frontmatter, the YAML block at the top of the file:

```yaml
---
description: "Create plugin settings file with user preferences"
allowed-tools: ["Write", "AskUserQuestion"]
---
```

Those two tools match the two things the command does. AskUserQuestion gathers the user's preferences, and Write creates the `.claude/my-plugin.local.md` settings file from the answers. The `description` field gives the one-line summary of the command's purpose.